The Zoom Video SDK UI Toolkit has its own stylesheet, which an application must import. The Zoom plugin for Claude, on its UI Toolkit troubleshooting page, gives this path for the toolkit CSS:

```
@zoom/videosdk-ui-toolkit/dist/videosdk-zoom-ui-toolkit.css
```

Importing that file is the page's first fix when CSS is not loading or the interface looks unstyled. Its second fix applies to projects built with a bundler, with Vite and Next.js named: the developer should verify that CSS handling is enabled.